`mcp_servers` is the array where a Claude Managed Agents agent lists its MCP server connections. It does not hold the MCP toolset. That toolset is written as an entry in a second array, `tools`, which it shares with the agent toolset and with any custom tools. Both arrays are optional top-level fields of the agent object, the stored configuration that sessions reference by ID, so an agent with no MCP needs can omit `mcp_servers` entirely.